**Once a TRES Finance export has been triggered, Claude can hand me the download link straight away, can't it?**

Not yet. The tres-cost-basis skill in the TRES Finance plugin for Claude Code tells Claude to poll the `report` query about every 10 seconds until `status` is `"DONE"`, and only then present the `downloadUrl`. While the status is `IN_PROGRESS`, the file has not been written to S3 yet, and the link returns a NoSuchKey error. The skill marks this warning as critical. The polling query is ordered by `"-created_at"`:

```graphql
query Reports($limit: Int, $offset: Int) {
  report(limit: $limit, offset: $offset, ordering: "-created_at") {
    totalCount
    results {
      id
      name
      status
      downloadUrl
      createdAt
    }
  }
}
```